Changed permissions and a deleted role call for different repairs when your Google Cloud Storage bucket stops working. If grants or settings were modified, apply the setup once more with identical values, and confirm that nothing in the plan gets destroyed. If a custom role was removed, applying again leaves it missing, and you have 7 days to recover it. For customer-owned storage in the Enterprise Frontier Safeguards (EFS) beta, the command for that recovery is:

```bash
gcloud iam roles undelete
```